# Launch review: what customers see of a Linked billing app

A reviewer examined a draft registration for Linked billing, the beta Claude API feature that lets a product's customers pay for Claude usage. The registration is an OAuth app, made with **Create** on the OAuth apps page of the Claude Console.

| Field | Draft value |
|---|---|
| Name | Claude Analytics Official |
| Logo | 128 × 128 PNG |
| **Bill and link to organizations** | Not selected |
| Linked Billing Beta Terms | Not accepted |

**Name.** The draft opens with "Claude", which isn't allowed. The same ban covers "Anthropic" and look-alikes, and "official" can't appear next to either word. Customers see the name while approving, so put the product first: "Example Analytics for Claude".

**Logo.** This file is too small. A logo has to be square, PNG or JPEG, between 256 and 2,048 pixels per side, and no larger than 2 MB. With none uploaded, the app's initials are shown. Add the homepage on the **Appearance** tab too.

**Permission and terms.** Select **Bill and link to organizations** under **What the app can do**. It supplies the `billing:attribution` scope that billing customers depends on. The creator also has to accept the terms on the organization's behalf.

**Redirect URI.** The app links its client ID to this address, where the browser lands after approval. Confirm that it satisfies the redirect URI rules.

**Pilot plan.** The app starts out in testing, so the pilot participants belong on **Test users**. Nobody else can link it until it goes live.